**Why a Claude Code project thread stays blocked after you say "go ahead"**

Suppose a task in your Claude Code project has stalled on an approval, you wrote "proceed" in the main project conversation, and nothing moved. This is expected in Projects (public beta): the conversation where Claude coordinates work can't grant approval on behalf of a thread, the session running one task. What the task needs is an answer to its permission prompt, which sits inside the thread itself. Look under **Waiting on you** in the Overview pane's **Threads** tab, open the thread, and answer the prompt.